**Stopping a destructive command before it runs**

Grace runs a cleanup agent on a research lab's build server. A line in her prompt asks it never to wipe directories, but she wants her own code to refuse such commands.

The Claude Agent SDK provides this through a programmatic `PreToolUse` hook, a callback passed to `query()` that inspects a tool call before it runs. Returning a `"deny"` decision blocks the call and gives Claude the reason. In Python:

```python
async def audit_bash(input_data, tool_use_id, context):
    command = input_data.get("tool_input", {}).get("command", "")
    if "rm -rf" in command:
        return {
            "hookSpecificOutput": {
                "hookEventName": "PreToolUse",
                "permissionDecision": "deny",
                "permissionDecisionReason": "Destructive command blocked",
            }
        }
    return {}
```

Bash commands containing `rm -rf` are denied. The empty dict, or an empty object in TypeScript, is not an approval. It makes no decision, so the command goes through the normal permission flow.